Eve Legal, an AI-native platform for plaintiff-side law firms, handles client intake as well as casework. According to Anthropic's case study, Eve transcribes the calls coming into a firm's call center and scores each one, so intake teams know immediately which cases they can help with. The platform also has voice agents that answer, prioritize, and sign potential clients automatically.